**Error: `fallback_credit_token: invalid or malformed`**

This message belongs to fallback credit, a Claude Platform beta (`fallback-credit-2026-07-01`) that lets a refused request be retried on another model without paying to cache the conversation twice. It arrives as a 400 `invalid_request_error` and means that the credit token on the retry was changed or cut off.

```text
fallback_credit_token: invalid or malformed
```

There are two fixes: send the token exactly as it was received, or retry with no token.